The coordinator's `allowed_domains` and `blocked_domains` in a multiagent Claude Managed Agents session are not frozen at session create. Updating the tools of the session while it is idle changes them, and every thread is bound by the new lists from its next turn. A roster agent (an agent the coordinator can call) is affected through this layering only. The lists defined on the roster agent itself remain what they were when the session was created.